**Choosing the input for an approval rule**

Start from what the approval requirement depends on. When it turns on which files a pull request touches, a Claude Approvals rule decides from paths. When it turns on the author or the count of changed lines, the rule decides from facts, meaning details of the pull request itself. Some conditions fit neither, such as how risky the change is. Those call for a classifier, which answers a question about the change so that the rule can act on it. Claude Approvals is a public beta on Team and Enterprise plans.